**Question:** I'm new to the Claude API and want my requests to include web search. What do I put in the request, and what knobs does it have?

**Answer:** Add an entry to the `tools` array of your Messages API request (`POST /v1/messages`). For the `web_search_20250305` version of the web search tool, the entry carries that string as its `type` and `web_search` as its `name`:

```json
{"tools": [{"type": "web_search_20250305", "name": "web_search"}]}
```

The name `web_search` is how the model calls the tool and how it appears in `tool_use` blocks. Eight further fields are optional: `allowed_callers`, `allowed_domains`, `blocked_domains`, `cache_control`, `defer_loading`, `max_uses`, `strict` and `user_location`. The two domain fields filter results and cannot be used together, `max_uses` caps the number of uses in the request, and `user_location` helps provide more relevant results.